**Where `remoteControlAtStartup` takes effect**

`remoteControlAtStartup`, the Claude Code setting that auto-connects Remote Control when an interactive session starts, can go in any settings file: user, project, local, or managed. Claude Code ignores a `true` that comes from project or local settings, though. A repository can therefore turn auto-connect off for its checkout but can't turn it on. Claude Code also reads a value that older versions left in `~/.claude.json`.